**Q: How does starting a call differ between Zoom's Video SDK and its Meeting SDK? Can both be scheduled?**

Only the Meeting SDK's meetings can be scheduled. The Video SDK skill in the partner-built Zoom plugin for Claude (anthropics/knowledge-work-plugins) contrasts the two on session creation. With the Video SDK, pre-creation is not required. A session starts when the first participant joins with a topic, which is any string the developer defines, and scheduling does not apply because sessions are ad-hoc. With the Meeting SDK, you create the meeting via API first, and participants then join an existing meeting ID that comes from the API.